Human approval on every send and prompts written in plain language are how sellers stay in control of their Claude Cowork workflows, as Anthropic presents it, while Salesforce and the data warehouse are still the system of record. Anthropic covers this approach to control in its on-demand sales webinar, "How Anthropic's sales team run their week with Cowork."